**How would I find out that the server refused to start a workflow at all?**

Watch for `workflow_run.error` with a `null` `workflow_run_id`. Claude Managed Agents (beta) sends this event both for a start that the server refused and for an error of an existing workflow run (an execution of a program the agent wrote). A `null` ID means no run started. The event's `error` has a `type` and a `message`, and the message is safe to log.

With a real ID, log the error and leave the run open, because this event isn't the run's end. Keep tracking until `workflow_run.status_ended`. A run that ends in `error` sends `workflow_run.error` first, carrying the same error that the ending then reports.